**Q: If I set our Claude org to "Approve automatically," people just get turned away once we run out of seats, right?**

They don't. In a Claude Team or Enterprise organization, "Approve automatically" is one of two New member approval modes, and it adds users to the organization's lowest available seat tier as soon as they ask to join. Billing begins the moment a user joins. If the organization has no available seats, billing auto-expands and a new seat is purchased immediately, so your current seat count doesn't act as a cap.

If you'd like to review each join request before anyone is added or billed, choose the other mode, "Require admin approval."